**How the PDF Viewer plugin runs**

The PDF Viewer plugin in Anthropic's anthropics/knowledge-work-plugins repository works through a local MCP server, a server process that runs on the user's own machine and is launched via `npx`. The server package is:

```
@modelcontextprotocol/server-pdf
```

No API keys or remote services are needed, and the PDF server starts automatically when the plugin loads.